A museum's audio-guide team wants an agent to summarize exhibition pages, and the developer asks how a page's address should reach it. In Claude Managed Agents (beta, header `managed-agents-2026-04-01`), the built-in `web_fetch` tool opens only URLs that have already appeared in the session. Five sources count:

- the text of a user message, including end-user text the application relays
- the description of a `user.define_outcome` event
- the address of a web search result
- the text of a page `web_fetch` returned earlier, where the full URL is shown (a PDF does not count)
- the text of a custom tool's result when Claude called the tool directly, unless the result is marked `is_error: true`

The team can write the exhibition index's URL in a user message. Full URLs displayed in that fetched page then count too, provided the page is not a PDF.